`model-update`, a slash command in the equity-research plugin of Anthropic's anthropics/financial-services repository, handles its company ticker argument in two ways. When the user supplies a ticker, the command tells Claude to use it. When no ticker is given, Claude is instructed to ask the user two things: which financial model to update, and what changed. The command file states both cases:

```
If a ticker is provided, use it. Otherwise ask the user which model to update and what changed.
```